No conversion path turns the Anthropic organization you have today, including one that calls the Claude API directly, into an organization for Claude Models on Google Cloud (Anthropic managed). Your files, skills, batches, and Claude Managed Agents resources will stay where they are, so decide how to handle them. Begin by creating the new organization, then set up access and configuration again, account for those stored resources, update your integration, and move traffic over. Plan the whole move as a cutover.